**How do I turn rows from my own search index into citable input in Python?**

Convert each row into a block with a source, a title and a list of text blocks, put those blocks in the user message, and add the question as the last item. With the Claude Messages API and the Python SDK, the type for each row is `SearchResultBlockParam`, and `TextBlockParam` wraps both the passages and the question. Every result in the request must share one citation setting.

```python
from anthropic.types import TextBlockParam, SearchResultBlockParam

client = Anthropic()

rows = [
    ("kb://backup", "Backups", "Backups run nightly."),
    ("kb://restore", "Restores", "Restores are started from the admin page."),
]
blocks = [
    SearchResultBlockParam(
        type="search_result",
        source=source,
        title=title,
        content=[TextBlockParam(type="text", text=text)],
        citations={"enabled": True},
    )
    for source, title, text in rows
]

response = client.messages.create(
    model="claude-opus-5-6",
    max_tokens=1024,
    messages=[
        {
            "role": "user",
            "content": blocks + [TextBlockParam(type="text", text="When do backups run?")],
        }
    ],
)
```